**Lost updates, errors, caching and `seek` in MCP filesystem work**

Two writers need a way to avoid a lost update, and clients need to handle failures the same way across servers. Optimistic concurrency control and typed errors answer those needs for Model Context Protocol (MCP) Resources. Filesystem operations also have to fit with change notification and caching, namely `notifications/resources/updated`, `ttlMs`, `cacheScope` and `lastModified`. For `seek`, only a recorded conclusion is demanded. Accepted work has to cover all of this to satisfy the success criteria of the MCP Filesystems Working Group.